# Editor's notes on a draft post about Claude API prompt caching

A teammate drafted four sentences about prompt caching, the Claude API feature that lets requests reread a stored prompt prefix cheaply. Each needs a correction.

**Draft: "Anthropic ran Claude Opus 5.5 without caching and paid 6.8 times more."**
No uncached run produced that factor. Anthropic re-priced recorded tokens from triage sessions that used the 5-minute cache with no pauses, billing every input token at the input price and leaving output unchanged. At `medium` effort that gave $6.93 USD against $1.02 USD. The same method gave 7.3 on Claude Sonnet 5.5: $3.70 USD against $0.51 USD for a 40-request conversation.

**Draft: "The Sonnet sessions had thinking off."**
They set no thinking option, which leaves thinking at the model's default. Claude Sonnet 5.5 then thought in 38% of requests. Claude Sonnet 5 thought in 41 of 121 requests uncached and 40 of 120 cached. Claude Opus 5.5 at `medium` did so in 79%.

**Draft: "A 4% gap proves one cache duration wins."**
The Claude Sonnet 5.5 duration comparisons rest on three sessions per cell, two for the 6-minute figures. Two equivalent setups, the 5-minute cache with and without keep-alive refresh requests when nothing pauses, differed by up to 23% within one run. A few percent is no clear effect.

**Draft: "Top conversations read 96% from cache."**
The unit is the organization-day, because the API has no conversation identifier. One counts as an agent loop when its requests carry tool definitions and tool results, prompts average 9 or more prior tool calls, caching was used, and at least 10 such requests were made. In August 2026 the top decile read 95.9% or more for coding and 94.2% to 94.8% for support, research, data and other agents.